**Q: How does the end of a range work when pulling skill usage, and what happens if I leave it off and midnight passes while I'm paging?**

On the Claude API's beta endpoint `GET /v1/organizations/analytics/skills` (Claude Enterprise plan, `read:analytics` scope), `ending_date` is a UTC YYYY-MM-DD date that closes the range exclusively, so that day itself is not included. It is valid only alongside `starting_date`, can be at most 366 days after it, and can be at most today.

Omit it and it defaults to today. That default is resolved once, when the first page is served, and reused for the rest of the pagination sequence, so your range stays fixed past midnight.

```
GET /v1/organizations/analytics/skills?starting_date=2026-03-01&ending_date=2026-03-08
```

This example covers March 1 through March 7.